Gareth supports developer tooling at an insurance firm. A teammate reports that one tool from their MCP server is missing in Claude Code. Its input schema starts with `anyOf`, and Gareth had understood that Claude Code copes with that.

Usually it does. The Claude API rejects `anyOf`, `oneOf`, and `allOf` at a schema's root, so Claude Code merges the branches' properties into one object. In two cases it skips the tool instead:

- Claude Code can't produce a schema that the Claude API accepts.
- Feature flag fetching is on, but the flags haven't arrived.

Gareth doesn't have to guess which case applies, because Claude Code records the reason in the MCP debug log. He asks the teammate to start a session this way and check that log:

```bash
claude --debug=mcp
```